Claude Code becomes the primary tool for building a minimum viable product (MVP) once architecture and scope are defined, according to Anthropic's "The Founder's Playbook: Building an AI-Native Startup." Founders use it to generate, test, debug and iterate on the codebase. The guide attaches a condition: each session should carry out product decisions the founder has already made and should not become an occasion to add new ones. It states the goal as "a codebase whose structure you can explain, not just a codebase that runs."